**Glossary: terms behind per-session configuration in Claude Managed Agents (beta)**

**Session.** An agent instance within an environment. Its create request identifies the agent through the `agent` parameter, which has three forms.

**Agent ID string.** The first form. It starts the session on the agent's latest version.

**Pinned-version object.** The second form, marked `type: "agent"`. It selects exactly which version runs.

**Overrides object.** The third form, marked `type: "agent_with_overrides"`, and the only one that changes parts of the agent's configuration for a single session. It suits a trial of a different model or a one-time extra tool, where cutting a new agent version is unnecessary.

**Override scope.** The session being created and nothing else. The agent resource is not modified, no version is added, and other sessions that reference the agent are untouched.

**Effective skills.** The skills that the session actually has, whether inherited or overridden. Skills need the `read` tool, so an override that sets `tools` to `null` or `[]` gets a 400 error when this list is non-empty. With an empty list, `tools` is cleared as requested.

**`inference_geo`.** A field of the `model` object. Included in a session's `model` override, it fixes the geography that serves the session's model requests, whether or not the agent's model had a pin of its own.

**`allowed_inference_geos`.** The workspace setting against which an overridden `inference_geo` is validated when the session is created.

**`default_inference_geo`.** The workspace setting that a session follows when its `model` override omits `inference_geo`.